# Runbook: upgrading a codebase and a managed agent to the 5.2 models

Use this runbook when one project has both Messages API code and a Claude Managed Agents agent.

**1. Choose the model ID.** The options are `claude-fable-5-2` (Claude Fable 5.2) and `claude-mythos-5-2` (Claude Mythos 5.2). Their capabilities, request rules and thinking-block handling match, so the choice comes down to availability and rate limits.

**2. Ask Claude for a read-only report.** This command lists what would break and leaves the files alone:

```text
/claude-api list what breaks moving to claude-fable-5-2. Don’t edit code.
```

**3. Migrate the project.** After reviewing the report, run:

```text
/claude-api migrate this project to claude-fable-5-2
```

**4. Treat the managed agent as its own job.** The migration guide for the 5.2 models covers Messages API code. Claude Managed Agents has separate steps for moving an agent to a new model, so follow those.

**5. Update the advisor in the same change.** If the agent has an advisor, it has two model names. A Claude Fable 5.2 executor (the agent's own model) needs a Claude Fable 5.2 or Claude Mythos 5.2 advisor, so set the advisor's `model` to `claude-fable-5-2` or `claude-mythos-5-2` when you change the agent's model.

**6. Remove the agent's speed setting.** Delete `speed: "fast"` from the agent's `model` object if it is there. This step is specific to Managed Agents: in Messages API requests, both 5.2 models support fast mode on the platforms listed for each model.

**7. Check for Priority Tier traffic.** Neither Claude Fable 5.2 nor Claude Mythos 5.2 is supported on Priority Tier.